**Prompt review: migrating a report-writing agent to Claude Opus 5**

A team moved an agent that investigates a repository and saves a Markdown report from an older model to Claude Opus 5. Their system prompt included these lines:

```text
Include a final verification step for any non-trivial task.
Use a subagent to verify.
Double-check your answer.
```

**Comment 1: delete the first two lines.** Claude Opus 5 checks its work unprompted. Explicit verification orders push it into over-verification, and taking them out saves tokens without lowering quality. The harness also runs a separate verification stage inherited from the earlier setup. That kind of legacy scaffolding has the same effect and should be removed too.

**Comment 2: delete the third line.** Claude Opus 5 is good at spotting and repairing its own errors. A request to double-check, or to "re-verify before responding," stacks on top of what the model already does, so the team pays more for results that are no better.

**Comment 3: something is missing.** Nothing in the prompt governs the size of the report. Files that Claude Opus 5 writes to disk, including reports, Markdown documents and summaries, often come out longer than those from prior models. This tendency is separate from how wordy the model is in conversation, so written documents need their own calibration.

The revised prompt replaces all three lines with one:

```text
Match the length of written documents to what the task needs: cover the substance, but do not pad with filler sections, redundant summaries, or boilerplate.
```